`claude-sonnet-5-6`, `claude-sonnet-5-5`, `claude-sonnet-5` and `claude-sonnet-4-6` make up the Active Claude Sonnet lineup, meaning Anthropic fully supports and recommends them. Their tentative retirement dates, in that order, are not sooner than December 21, 2027, September 28, 2027, June 30, 2027 and February 17, 2027. The dates hold on Anthropic-operated platforms, including the Claude API, while partner-operated platforms can differ.